Fixing a rejected Claude API beta starts with two questions, because a single response covers both causes. Is the value in the `anthropic-beta` header, which turns on experimental features, spelled exactly as the feature documents it? If it is, does your organization have access to that beta? A no to either leads to the same outcome: an HTTP `400` response of type `invalid_request_error`, reporting an unexpected value for the header. A valid, correctly typed name therefore doesn't rule the error out.